Running each tool, formatting what it returns, and managing the conversation are chores that come with giving Claude tools through the Messages API. They start whenever a response stops with `stop_reason: "tool_use"`, meaning Claude is calling a tool you need to run. Most implementations don't need hand-written code for these steps, since Claude Platform offers a component that performs all three automatically: the tool runner.